**Where `remoteFileDownloads` can be set in Claude Desktop**

`remoteFileDownloads` is the Claude Desktop key that decides which files users can download to their device from an SSH host or from a Code session in WSL. It takes `limited`, `all`, or `none`, and it requires Claude Desktop 5.1231.0 or later. The key can be set in four places: device management (a profile or policy), the Enterprise Admin Console, a bootstrap response from a bootstrap server, or Claude Desktop's in-app configuration window. In that window, the key appears only in Claude Desktop 5.11492.0 or later, and only while Code is enabled.